**Interpreting dates and statuses from Infor M3 in Claude for Manufacturing**

Claude for Manufacturing is a reference plugin in Anthropic's `claude-plugins-official` repository, and its skills read plant data from one ERP system, either Oracle NetSuite or Infor M3. The shared file `shared/erp-connectors.md` sets out how the skills should interpret M3 responses, and two of its rules concern values whose format is not consistent.

Dates are the first case. According to the file, M3 writes them both as `YYYYMMDD` and as `YYYY-MM-DD`, so `20261015` and `2026-10-15` are the same day. The two formats can sit in a single record, and shipments carry one of each, which is why the skills are told to read both. Times arrive as four digits: `1600` is 16:00.

Statuses are the second case. M3 may return a status as a number or as a name, and a purchase order searched with `Put-away` can come back as `"75"`. The instruction is to key status logic on the code. The codes listed are:

| Record | Code | Meaning |
|---|---|---|
| Order line | `66` | delivered |
| Order line | `77` | invoiced |
| Order line | `90` | deleted |
| Purchase order | `75` | put away |
| Purchase order | `85` | invoiced |

Invoiced is therefore `77` on an order line but `85` on a purchase order. A deleted record, code `90`, is excluded from every count.

Work orders follow a different convention. They are judged by the name in the `WorkOrderStatus` field, and two names count as closed: `OrderCompleted` and `OrderReady`.